# Questions and answers: what artifact metadata shows in the Claude Compliance API

**Which requests does the Artifacts resource offer?**
It offers two GET requests, one for an artifact version's metadata and one for its content. Each takes an artifact version ID in the path as `artifact_version_id`.

**Does the metadata request include the artifact body?**
No. `GET /v1/compliance/apps/artifacts/{artifact_version_id}` answers with an `ArtifactRetrieveResponse` object that omits the content body. The body has to be fetched from the sibling endpoint, whose path adds `/content`.

**Can the metadata link an artifact to a chat?**
Yes. The chat that the artifact belongs to is identified by the `claude_chat_id` string.

**When was the version made?**
The version's creation timestamp is in `created_at`, a string in date-time format.

**How large is the content?**
The number in `size_bytes` states the size of the artifact content in bytes, measured in UTF-8 encoding. It is available from the metadata request, so the size can be read without downloading the body.

**What kind of artifact is it, and what is it called?**
A MIME-like value such as `application/vnd.ant.code` appears in `artifact_type`, and the artifact's title appears in `title`. Either string can be null.

**How does the metadata relate to the body that the other endpoint returns?**
The `md5` field connects them. It is the MD5 hash of the UTF-8 encoded artifact content, expressed in lowercase hex, and it matches the `content` field in the response from the `/content` endpoint.